Hannah, a data scientist new to a genomics team, has just unzipped a quality control add-on for single-cell RNA-seq data into a folder on her laptop. Nothing announced success, and she doesn't want to begin an analysis only to learn that Claude Code never picked it up.

Claude Code has a command for this check. After installing the single-cell-rna-qc skill, which lets Claude perform quality control on .h5ad and .h5 files, she starts Claude Code and runs:

```
/skills
```

She then looks for single-cell-rna-qc in the list. Seeing that name is the confirmation step of the installation. If it isn't there, the thing to compare against is the intended layout: the ZIP unzipped into a folder named single-cell-rna-qc inside `~/.claude/skills/`, with the skill's SKILL.md file at `~/.claude/skills/single-cell-rna-qc/SKILL.md`.